Adding up only the scored cases understates what an eval hill-climb on a Claude app has cost, because failed attempts can carry billed tokens as well. Their `usage` sits in a sidecar file, `errors.jsonl`, kept per variant. To check spend against a budget in `/claude-api hillclimb`, take that billed failure usage and add the sum of `cost_usd` from all rounds' `vN/results.jsonl` files. Work the number out from the files on disk; a counter carried from round to round is not used.